**Running a browser-based SSO sign-in from Claude Code**

A browser-based SSO sign-in modifies the `.aws` directory and may print a URL or code that you need to see. Claude Code on Amazon Bedrock can launch such a command once your AWS credentials expire, and in an interactive session the printed output is visible to you. One limit applies: there is no way to send keyboard input to the command. The place for this type of command is the `awsAuthRefresh` setting in the Claude Code settings file.